**How do I add the Claude Code Base Action to a workflow, and can the prompt live in a file?**

Add a step with `uses: anthropics/claude-code-base-action@beta`, then supply the prompt under `with:`. The `prompt` input takes the text directly:

```yaml
- name: Run Claude Code with direct prompt
  uses: anthropics/claude-code-base-action@beta
  with:
    prompt: "Your prompt here"
    claude_args: '--allowedTools "Bash(git:*),Read,Glob,Grep"'
    anthropic_api_key: ${{ secrets.ANTHROPIC_API_KEY }}
```

A file works as well. The `prompt_file` input takes the path to a file that contains the prompt:

```yaml
- name: Run Claude Code with prompt file
  uses: anthropics/claude-code-base-action@beta
  with:
    prompt_file: "/path/to/prompt.txt"
    claude_args: '--allowedTools "Bash(git:*),Read,Glob,Grep"'
    anthropic_api_key: ${{ secrets.ANTHROPIC_API_KEY }}
```

Both steps use the same `uses:` line and differ only in how the prompt reaches Claude Code.